**Q: I've built agent loops before, and I'd guess the Autonomous Coding Agent Demo in claude-quickstarts keeps one long conversation going across all its sessions. Correct?**

It doesn't. Each session in Anthropic's Autonomous Coding Agent Demo runs with a fresh context window, so a new session starts without the previous conversation. Progress is persisted outside the context, through `feature_list.json` (the file of test cases, where features are marked as passing) and through git commits.

Between sessions, the agent continues automatically after a 3-second delay. To pause it, press `Ctrl+C`. To resume, run the same command that started it. For example, if you launched the demo as follows, repeating the line resumes the work:

```bash
python autonomous_agent_demo.py --project-dir ./my_project
```